**Environment admin settings in Claude Code on the web 2.1.334**

Admin settings for Claude Code on the web received several environment improvements in version 2.1.334 (December 1, 2026). The Default environment list was grouped under two headings, Anthropic-hosted and Self-hosted. In the admin details of a self-hosted environment, any session's row opened to show its ID and any runner. Revoking the token of a self-hosted session or runner produced a message saying that the token was revoked.